**Q: Timing question. Once the agent in Claude Managed Agents asks for one of my custom tools, does it keep working on other things and pick up the answer later?**

It waits. A custom tool in Claude Managed Agents (beta) is one that your own code runs, so the exchange is a pair of events. The agent emits `agent.custom_tool_use`, your code does the work, and your code posts a matching `user.custom_tool_result`. The agent waits until that result arrives.

Take a tool named `get_order_status`. The agent emits the `agent.custom_tool_use` event for it, your code looks up the order, and the status goes back as the `user.custom_tool_result`. With a self-hosted sandbox, the worker you run there can be the code that answers these calls.